**Q: We're moving a pipeline from Claude Fable 5.2 to Claude Mythos 5.2 now that we're verified. Do our token budgets or thinking settings need recalculating?**

A: The specs that those budgets rest on are identical across Claude Fable 5.2 and Claude Mythos 5.2. Each has a 1M token context window, which is both the default and the maximum, and each allows 128k max output tokens. They also share a tokenizer, the one introduced with Claude Opus 4.7. Thinking works the same way too: adaptive thinking is always on for both models, and the effort parameter is your control over how deep the thinking goes. On the Claude API, the model ID changes from `claude-fable-5-2` to `claude-mythos-5-2`.